A data engineer named Tomás tries to branch a conversation from his browser, and the attempt fails. He is using Claude Code Remote Control, which lets claude.ai/code drive a session on his own computer, and he selected **Fork** to continue the conversation in a new session.

Forking fails in certain sessions, so he checks how this one is hosted. If he launched the server with `claude remote-control --spawn session`, the server has room for its single session only and can't run a fork. If the session lives in the VS Code extension or in another app built on the Agent SDK, Claude Code declines to fork it. A busy session can also be declined; in that case Tomás waits until the session is idle and forks again. Forking also requires Claude Code v2.1.277 or later on his machine.